**One turn on `claude-sonnet-5`, the next on `claude-opus-5` (Python)**

Running the first turn of a conversation on `claude-sonnet-5` and the second on `claude-opus-5` in `acceptEdits` permission mode takes two setter calls placed between the prompts. Finish reading the first response, change the configuration, then send the next prompt; the `model` attribute of each `AssistantMessage` confirms which model replied. In the Python Claude Agent SDK, the setters belong to `ClaudeSDKClient`, since `query()` returns an iterator with no control methods.

```python
import asyncio

from claude_agent_sdk import AssistantMessage, ClaudeAgentOptions, ClaudeSDKClient

async def run_turn(client, text):
    await client.query(text)
    async for message in client.receive_response():
        if isinstance(message, AssistantMessage):
            print(message.model)

async def main():
    options = ClaudeAgentOptions(model="claude-sonnet-5")
    async with ClaudeSDKClient(options=options) as client:
        await run_turn(client, "Reply with exactly: ready")
        await client.set_model("claude-opus-5")
        await client.set_permission_mode("acceptEdits")
        await run_turn(client, "Reply with exactly: done")

asyncio.run(main())
```